A company selling bookkeeping software has not decided where its invoice-categorizing agent will run. The agent must recall how each client labels recurring expenses from month to month, and the team worries that this need will force the choice of cloud.

Memory stores in Claude Managed Agents hold information that an agent carries from one session to the next. They are offered through the Managed Agents API, in beta and for all models, on four platforms: the Claude API, Amazon Bedrock, Claude Platform on AWS, and Claude Models on Google Cloud (Anthropic managed).

The details differ. Amazon Bedrock uses the `managed-agents-2026-04-01` beta header for memory store requests, while the other three use `agent-memory-2026-07-22`. On Claude Platform on AWS and on Claude Models on Google Cloud (Anthropic managed), sessions on self-hosted environments can't use memory stores.